An IT lead at a game studio on the Claude Enterprise plan opens the role she built for contract programmers. It has granted Claude Code for months, and she now finds two related switches turned on that she never touched. She wants the contractors to keep coding with Claude, but without those extras.

Nothing is misconfigured. Custom roles, the Enterprise feature that defines what members can access, have Claude Code cloud sessions and Claude Code remote control turned on if they already granted Claude Code. This keeps users' access unchanged.

To restrict either one, she goes to Organization settings > Roles, clicks the contractor role, opens the Capabilities tab, and turns it off under Claude Code. Then she clicks "Save role." Because permissions add up across roles, a contractor keeps the capability if another of their custom roles still grants it.